Automation against a Claude Managed Agents session needs different commands from the ones a person uses to follow it by hand. The terminal view of `ant beta:sessions connect`, available from `ant` CLI 1.32.0, works only in an interactive terminal, so do not build a shell script around it. Write the script with the CLI's two session event commands instead: `ant beta:sessions:events stream` and `ant beta:sessions:events send`.